**Repository resources on a running Managed Agents session**

Repository resources are the GitHub repositories mounted in the sandbox of a Claude Managed Agents (beta) session. Once the session exists, two management operations apply to them: you can list them, and you can rotate their authorization tokens. The authorization token is the GitHub token used to clone a repository and push to it. In Python, listing is `client.beta.sessions.resources.list()` and rotation is `client.beta.sessions.resources.update()`, both performed on the running session.